**Less retyping of long commands and paths**

Mei works on Windows and runs the same long test command through Claude Code many times a day. She keeps it in a notes file to paste from, and she often mistypes deep folder names.

Claude Code's shell mode, entered by starting input with `!`, has two kinds of autocomplete that replace the notes file. History-based autocomplete completes from previous `!` commands in the current project: Mei types a partial command and presses `Tab`.

Live file path autocomplete covers the folders. Typing a token that contains a forward slash, such as `./src/` or `~/`, opens a dropdown of matching files and directories, and `Tab` accepts a match:

```bash
! ls -la ./src/
```

Mei should use forward slashes for this on Windows too.